A Windows systems engineer at an insurance broker serves most Claude Desktop settings from a bootstrap server. He added the switch that should block sign-ins to outside Claude Console organizations there, yet a test account still gets in with an organization that isn't on the list.

The switch is `enforceConsoleSignInOrgList`, supported in Claude Desktop 5.11492.0 or later, and it is in the wrong place. The app reads this key only from the managed profile that holds `forceLoginOrgUUID`, the list of allowed organization IDs. It doesn't read it from the admin console or from a bootstrap server. He moves the key into that profile and sets it to `true`.

If the test account still gets in, he checks the registry entry. On Windows, a key with a registry value type that the app skips counts as unset, so the app doesn't enforce the list.